**Doesn't Anthropic queue up writes until our key vault answers again?**

I told my team that anything produced while our key service was down gets held somewhere and saved afterward. Now I'm second-guessing that.

**Answer:** You'll want to correct it. On Claude Platform, when the key management service holding a workspace's customer-managed key (CMEK) is unreachable, records that Anthropic can't encrypt during the outage aren't kept. Data stored before the outage is a different matter: it's unchanged, although once the key stops working Anthropic can't decrypt what it protects until the service is reachable again. The remedy is restoring access to your key management service. CMEK is offered through Enterprise Frontier Safeguards, a beta feature, or through Enterprise Data Controls.